**Q: In Anthropic's Claude Tag marketing example, the first draft was exactly one page, as requested, right?**

It was two pages. Hema Thanki of Anthropic's product marketing team used Claude Tag, which brings Claude into Slack threads, and wrote: "@Claude, go through this Slack thread and come up with a one pager that [the requester] is asking for." Claude generated a two-page draft in about two minutes. The draft covered what the feature does in plain terms, the business case for it, and what implementation involves, and it had an appendix with more detailed information. Anthropic described the episode in its August 28, 2026 article "How Anthropic employees use Claude Tag."